`tool.read_write` is an attribute of the Claude for M365 add-in's `agent.tool_execution` span, with the value `read` or `write`. For six tools it reflects the permission mode, not what the tool does: `execute_office_js`, `store_blob`, and Outlook's `present_draft_email`, `present_draft_event`, `set_appointment_recurrence` and `update_writing_style`, the group known as `deferred` tools because the add-in does not hold them for approval before they start. For these, the value is `write` in "Ask before edits" and "Accept all edits" mode and `read` in "Skip all permissions" mode. The span is sent to a custom OpenTelemetry collector on Claude Enterprise or direct-provider deployments.